A commercial negotiator expects an AI vendor to refuse several requested changes. He needs to know what can go to the vendor and what to do when the answer is no.

Two sections of the `/vendor-ai-review` report, from Anthropic's `ai-governance-legal` plugin (`anthropics/claude-for-legal` repository), handle this. "Recommended redlines" holds the consolidated draft edits, which are to be reviewed with counsel before being sent externally. For critical issues where no fallback exists, Claude flags the issue for escalation and does not propose language.

"If they won't move" covers each 🔴 (Critical) and 🟠 (Significant) issue. It gives the fallback position from the team's playbook in `~/.claude/plugins/config/claude-for-legal/ai-governance-legal/CLAUDE.md`, or the entry "escalate — outside fallback", with routing per the escalation table. The negotiator can see, issue by issue, whether a fallback is available or the matter has to be escalated.